An engineering manager at a lending company wanted to know which AI tools developers at a big payments firm ended up reaching for most, before he proposed anything to his own team.

The PayPal case study on claude.com gave him one data point. It reported that Claude Code was among the most-used AI tools on PayPal's technology team. The wording mattered for his memo: the study said "among the most-used," so he described Claude Code as one of the leading tools there and did not call it the single top tool. For context, he added that the same study counted more than 12,000 PayPal employees using Claude across product, technology, and sales, with the technology team being where Claude Code stood out.